# From Spoken Requirements to JSON: A Linting Reviewer

A team lead describes the bot she wants. Each of her sentences maps to a piece of a Claude Managed Agents request, sent over raw HTTP with the `managed-agents-2026-04-01` beta header.

**"It should behave like an experienced reviewer."** This becomes the agent's identity on `POST /v1/agents`: `"name": "Code Reviewer"`, `"model": "claude-opus-5-6"` and, as a top-level field, `"system": "You are a senior code reviewer. Be thorough and constructive."` The `tools` array gets two members, the `agent_toolset_20260401` toolset and a custom tool.

**"It should be able to run our linter."** A tool that the developer defines is a `"type": "custom"` entry in `tools`:

```json
{
  "type": "custom",
  "name": "run_linter",
  "description": "Run the project linter on a file",
  "input_schema": {
    "type": "object",
    "properties": {
      "file_path": { "type": "string", "description": "Path to lint" }
    },
    "required": ["file_path"]
  },
  "permission_policy": { "type": "auto" }
}
```

The `auto` policy means that a call can pause for approval. On an unwatched run the answer is `deny`, and allowing every paused call is never right.

**"It must always say which file."** The `input_schema` handles this. It is an object schema whose one property, the string `file_path`, is listed in `required`.

**"It should look at `feature-branch` in our repo."** This requirement leaves the agent body alone. Repository, token and branch go into the `resources` array of `POST /v1/sessions`, sent after the agent exists:

```json
{
  "type": "github_repository",
  "url": "https://github.com/owner/repo",
  "mount_path": "/workspace/repo",
  "authorization_token": "ghp_...",
  "checkout": { "type": "branch", "name": "feature-branch" }
}
```

`mount_path` says where the repo is mounted, and `checkout` selects the branch by name.